**Q: My eval harness for a Claude-powered app grades outputs but throws the conversations away. I was going to add a second pass that calls the model again on each prompt just to save transcripts. Any problem with that?**

Yes, that design is a mistake. The transcript and the score for a case must come from the same model call. A second call produces a separate sample, so you would be storing one response while the grade belongs to another.

This matters when you hill-climb (run the eval, read the failures, change the app, repeat), because the transcript you read to diagnose a failure has to be the one that was graded. Change the harness so that the call being graded also saves its own transcript, along with `model`, `usage` and the grade dict for that case.